**An assistant message with content but no serving model**

Clients send conversation history along with their requests, and that history can contain assistant messages for which no captured response can be found. The Claude Enterprise Compliance API still includes such a message in the local session transcript, but it does not verify authorship and reports `model` as `null`. A model name is present only on assistant turns the Claude API captured, which have a `null` `provenance`, the sign of verified content. The unmatched history carries the `provenance.type` value `client_asserted`.